Being able to start or message an agent's sessions amounts to using whatever access that agent has to a protected MCP server. This holds in self-hosted Claude Managed Agents when the server obtains the agent's OAuth token through the beta feature called workload authorization grants (WAG), where the grant names the agent rather than the person who drives the session.